Where should the conversation history be updated? A developer coding a climbing gym's route-suggestion bot in Go put that step at the bottom of the loop, next to the tool results. Any early `continue` now skips it, and Claude's reply never reaches the transcript.

In a manual tool loop with the Claude API's Go SDK, record the reply right after the error check on `client.Messages.New`, before processing tool calls and before reading the stop reason:

```go
resp, err := client.Messages.New(context.Background(), anthropic.MessageNewParams{
    Model:     "claude-opus-5-6",
    MaxTokens: 16000,
    Messages:  messages,
    Tools:     tools,
})
if err != nil {
    log.Fatal(err)
}
messages = append(messages, resp.ToParam())
```

`resp.ToParam()` turns the response into a history entry. Placed here, it serves both later paths. When `pause_turn` (a server-side tool's iteration limit) triggers a re-send, the paused reply is already included. When tool results are added as a user turn, they follow the assistant message that asked for them.